**Our app launches soon and I'm nervous about request limits. Does every Claude API account get the same rate limits?**

No. Rate limits, which affect how many requests you can make, vary by usage tier. The Claude API has three tiers:

- **Start:** entry-level limits for getting started.
- **Build:** increased limits for growing applications.
- **Scale:** the highest standard limits, meant for production workloads.

Scale is the top of the standard range. If your launch needs limits beyond the Scale tier, contact Anthropic's sales team at https://claude.com/contact-sales, which also handles custom pricing arrangements. The standard tiers differ in their limits, and all of them use the published model prices.